**A 401 or 403 in a Slack channel that has a second credential (Claude Tag)**

Suppose a host answers Claude's request from a Slack channel with `401` or `403`, although the workspace carries another credential for that host. In Claude Tag, Claude won't try again with the workspace's credential. The channel's credential was selected because it comes from the narrowest scope covering the request, and a rejection doesn't pass the request down the order to the workspace or to **Slack**, the scope for all connected workspaces. Claude Tag's credential precedence has no fallback after a failure.